**How to reach a first stable join with the Zoom Meeting SDK on macOS**

These steps follow the opening checks of the Meeting SDK macOS preflight runbook, which ships in the partner-built Zoom plugin for Claude in the anthropics/knowledge-work-plugins repository.

**Step 1. Verify what you are building.** The project should embed the Meeting SDK in a macOS app. An integration that uses only a REST `join_url` is a different path. If the app runs on a wrapper platform, which the runbook lists as Web, React Native or Electron, plan for extra runtime and bridge checks.

**Step 2. Gather the credentials.** You need:

- the Client ID and Secret of your Meeting SDK app;
- a Meeting SDK signature/JWT (JSON Web Token) that your backend generates;
- the meeting identifiers, namely `meetingNumber` and the password;
- a ZAK, when it is needed for a flow in which the host starts the meeting.

**Step 3. Put the calls in the right order.** Initialize the SDK and register event handlers first. Authenticate the SDK session or token second. Only then join or start the meeting or webinar, with credentials appropriate to the role. Handling of in-meeting events and of network and media state updates comes fourth.

**Step 4. Hold off on a custom interface.** Begin with the default, full UI. The runbook advises moving to a custom UI after join/start has become stable.